Packaging a local MCP server as an MCPB, a one-file bundle that carries its own runtime, involves compressing the project directory into a zip and checking that the manifest conforms to its schema. A single command covers both steps, so `manifest.json` gets a schema check as part of packing. That command is `mcpb pack`, run through npx as documented in the mcp-server-dev plugin's build-mcpb skill:

```bash
npx @anthropic-ai/mcpb pack
```